**Q: I'm new to this. How does the anthropics/skills `pptx` skill actually work with PowerPoint files? Is there one tool for everything?**

There isn't. A `.pptx` file is a ZIP archive of XML files, and Anthropic's `pptx` skill chooses its approach by task:

- **Creating a new deck:** write a `pptxgenjs` script, and build it as a structured deck (one based on a theme, layouts, placeholders and sections) unless the user asks for a quick throwaway.
- **Editing a deck or building from a template:** unpack the archive, edit `ppt/slides/slideN.xml`, then zip it again.
- **Reading content:** use one script for the text and another for a visual grid of the slides.

```
python scripts/slide_text.py deck.pptx
python scripts/thumbnail.py deck.pptx
```

Script paths are relative to the skill's directory.